**Q: Is there a screen showing exactly what Claude has stored about me? I'm on the legacy memory experience.**

There is. To view your memory exactly how Claude sees it, go to **Settings > Your Claude** and select "Manage" next to **Your memory**. If your account has the older Settings layout, go to **Settings > Capabilities** and click "View and manage memory."

Those paths are for Claude's legacy memory experience, still used by a small number of Team and Enterprise organizations. Its signs are **Memory** in **Settings > Capabilities**, or a **Generate memory from chat history** setting in the updated layout. To keep a backup or take your memory to another AI service, copy and paste it into a local file on your computer.